**Why Claude Code needs no tour of your repository**

Explaining a project's folder structure, conventions, test framework or component style to Claude Code is usually wasted effort. Claude reads the code at the start of every task and typically finds these faster than a person could describe them. Reading cannot reveal what was never committed, such as a choice settled in a meeting, a deploy routine known to one teammate, or the environment variable behind the integration tests. Reading also costs time when a fact is buried and must be dug up again every session. Those two gaps define the best practice: write down only what Claude can't find or would keep rediscovering.